The **Enterprise Frontier Safeguards** card, found under **Programs** in Anthropic's Verification Portal, holds the setup steps for creating or linking an internal organization, the one for staff use of Claude. Select the organization that carries customers' traffic in the portal first, then follow the card's steps. Enterprise Frontier Safeguards (EFS), which is in beta, is then set up in a new workspace in the internal organization.